**My backend sits between Claude and the customer's browser. What can carry the reply text from my server to the page while it is still being written?**

Server-Sent Events, usually abbreviated SSE. SSE allows a server to stream responses to the client in real time, and it is one of the characteristics suggested for the HTTP service wrapping a Claude support chatbot. The payoff is a smooth, interactive experience when working with LLMs.

Keep the two connections distinct. The Anthropic Streaming API is what you use to get streamed responses from Claude, while SSE in your own service moves text from your server to the client. Your front end then handles the incoming chunks and displays each as it arrives.